A Claude Code `settings.json` file has to be valid JSON with no comments in it, because Claude Code doesn't accept comments in a settings file. The documented example settings come in two versions for this reason: a copyable file, and an annotated `jsonc` version with a `//` comment above each key. The annotated version is for reading only. Paste from the plain one, then delete the keys you don't want.

```json
{
  "editorMode": "vim",
  "spinnerTipsEnabled": false
}
```